At an insurance analytics firm, a developer adds a new cost-center label to a claude.ai project using the ID saved in his config months ago. The request succeeds, yet the project that the team uses today doesn't show the label.

The project was upgraded in the meantime. An upgrade archives the classic project and creates an upgraded project in the new projects experience, with its own ID. The project tag endpoints (beta) accept either ID, which is why nothing failed. A tag set with the classic ID after the upgrade stays on the classic project and doesn't reach the upgraded project.

New work runs in the upgraded project, so tagging that work requires the upgraded project's ID. He copies it from the project's claude.ai URL, after `/project/` and before any question mark, updates the config, and sets the tag again.